Controllers in the Zoom Windows Meeting SDK expose two kinds of method, as the Zoom plugin's guide in anthropics/knowledge-work-plugins describes them. Actions change state: `MuteAudio` on the audio controller and `SendChatTo` on the chat controller are the examples given. Queries return information: `IsAudioMuted` on the audio controller and `IsHost` on the participants controller each give back a `bool`.

```cpp
audioCtrl->MuteAudio(userId, true);        // DO something
chatCtrl->SendChatTo(L"user", L"hello");   // DO something

bool isMuted = audioCtrl->IsAudioMuted(userId);    // GET information
bool isHost = participantsCtrl->IsHost(userId);     // GET information
```